**`ANTHROPIC_API_KEY` in a hosted Claude Agent SDK deployment**

`ANTHROPIC_API_KEY` is the environment variable from which the Claude Agent SDK's `claude` CLI subprocess reads its key for the Anthropic API. When hosting the SDK yourself, there are two ways to handle the key. The first is to supply the variable's value from your secret manager. The second is to set `ANTHROPIC_BASE_URL` so that model calls are routed through a proxy, and to have that proxy inject the key outside the container.